To get a real Word list out of the `docx` JavaScript library, the list has to come from the Document's `numbering` config. Typing a bullet into text with `new TextRun("• Item")`, or inserting one with `new SymbolRun({ char: "2022" })`, only yields a fake list that does not work properly. That warning comes from `docx-js.md`, the docx skill tutorial in the resume-generator demo of anthropics/claude-agent-sdk-demos, which instructs Claude to always use the numbering config instead. A proper item points at a bullet entry defined in that config:

```javascript
new Paragraph({ numbering: { reference: "bullet-list", level: 0 },
  children: [new TextRun("First bullet point")] })
```